`read:compliance_org_data` is a Compliance API scope for an Enterprise Admin API key. It reads organization metadata (names, types, roles and groups), effective settings and security posture. It can also call every Plugins API `GET` endpoint and every Connectors API `GET` endpoint, the latter in beta. The scope works only while the Compliance API is on.